A developer who wants to adjust a Claude app, re-run its eval and adjust again needs each full pass back quickly, in minutes and not hours. Running the test cases concurrently gets there, provided the number of simultaneous requests is held near the rate limit of the account. A Python runner can apply that cap with a tool such as `asyncio.Semaphore`.